An engineer at a hospital supply firm is automating team transfers. When someone moves from purchasing to finance, he wants to see who is in each access group in the firm's Claude Enterprise tenant, add the person to the new one and take them out of the old one.

The Claude API handles RBAC Group membership with three calls:

```
GET    /v1/organizations/rbac_groups/{rbac_group_id}/members
POST   /v1/organizations/rbac_groups/{rbac_group_id}/members
DELETE /v1/organizations/rbac_groups/{rbac_group_id}/members/{user_id}
```

`GET` lists the members, `POST` adds a User, and `DELETE` removes the User named by `{user_id}`. His transfer job has one boundary: for groups provisioned by an identity provider, marked with source type `"scim"`, membership cannot be modified via the API. Adding and removing are both ruled out for those groups.